Whether a shell command can change a protected memory file in Claude Managed Agents depends on where the session runs. On a cloud sandbox it cannot, because the filesystem mount of the memory store (public beta, text documents that last across sessions) is read-only. On a self-hosted sandbox it can: `bash` may modify the downloaded local copy, since the restriction lives in the worker's `write`/`edit` tools and in the upload path. The setting behind both cases is the same one, `access: "read_only"` on the session's `memory_store` resource.